D&B Hoovers is a connector listed in the Claude marketplace. Its listing says it brings D&B commercial intelligence, meaning business data about companies and contacts, directly into Claude. The intended users are sales and revenue teams, and the listing states that the connector helps them identify, prioritize and act on buying signals.